Trying a Claude API capability before its general release means using a beta feature, which exists to test new functionality and gather early feedback. With the Anthropic Java SDK this usually takes two steps. While building the message parameters, attach the feature's beta header with `.addBeta()`, and then send the request through the client's `beta()` method, which exposes most beta API features:

```java
BetaMessage message = client.beta().messages().create(
    MessageCreateParams.builder()
        .model(Model.CLAUDE_OPUS_5_6)
        .maxTokens(1024L)
        .addBeta(AnthropicBeta.CONTEXT_MANAGEMENT_2025_06_27) // context editing
        .addUserMessage("Hello, Claude")
        .build());
```